**Q: `NotSupportedException` on a `UserProfiles.ActionUrls` call with `AnthropicAwsClient`. C#, Anthropic.Aws 0.7.0. Bug?**

No, the exception is deliberate. `AnthropicAwsClient` is the client in Anthropic.Aws, the AWS package of the Anthropic C# SDK. Version 0.7.0, released on 2026-10-20, made that client throw `NotSupportedException` for `UserProfiles.ActionUrls` requests. The reason was that the AWS gateway doesn't support those requests, so the exception reports a limitation of the gateway and not a mistake in how you wrote the call. The 0.7.0 change covered `UserProfiles.ActionUrls` requests on `AnthropicAwsClient` specifically. Code that sends them through this client should expect the exception, and the practical fix is to keep those requests out of the code path that uses the AWS client.